A catering company's planning agent keeps its notes in a memory store, and the operations lead wants them arranged by venue. The developer has been regrouping them manually after each automated cleanup.

That cleanup is a dream, the asynchronous job started by `POST /v1/dreams` in the Claude API, which reads a memory store and past sessions and writes a reorganized version. The request has an optional `instructions` parameter: guidance that steers how the dream reads the sessions and how it organizes the output memory store. The text can be 1 to 4,096 characters long, so an empty string is too short.

```json
"instructions": "Group the notes by venue, and focus on kitchen and delivery details in the sessions."
```

The dream object repeats the guidance in `instructions`, or shows `null` when none was given. Create a Dream is in beta (`anthropic-beta: dreaming-2026-04-21`) within the research-preview Dreams API.